`unenforced_rule` marks a proposal left pending in the `openshell-policy/` demo of anthropics/claude-quickstarts; `unproven` with `without enforced inspection` signals the same problem. The proposed rule names a `protocol` without `enforcement: enforce`, or it sets `tls: skip` or `allowed_ips`. The fix is to reject it with a reason using `openshell rule reject`, so that the agent proposes it again with `enforcement: enforce`. Approving it as it is means the sandbox no longer proves inside the ceiling, the signed policy limit, and gets no worker at the session's next work item.